For two years a bakery owner built her Monday sales report by hand. Then an assistant told her it was "saved" as a recurring job, so she stopped. Weeks later she realizes no report has ever arrived.

The chain-seams guide in Anthropic's Small Business plugin describes this failure as silent and slow. The owner says yes, hears "saved," and drops the manual work because it seems handled. When nothing arrives, she first assumes she missed it and then assumes the plugin is broken, and the guide says she is right. It notes that the `/report-pack` command names this exact failure in its own text ("a silent Monday reads as the plugin being broken, and the owner stops expecting it") and then causes it.

The guide's rule is one line: "Never tell an owner a schedule is set unless something was actually scheduled."